Having just connected her meeting notes to Claude, an account executive named Rosa faces an empty message box and is unsure what kind of request makes sense.

The Claude Marketplace listing for Granola, the AI notepad for meetings, suggests four prompts under "Try asking":

- "What did we decide about pricing in last week's meeting?"
- "Where do things stand with Acme across all our calls?"
- "Draft a follow-up email from today's call with Acme."
- "What was on the roadmap slide in Tuesday's planning meeting?"

They cover recalling a decision, checking a customer's status over several calls, drafting from a meeting, and asking about a slide. Rosa can swap Acme for her own customer's name. Seeing slides requires Granola's Snapshots feature to be turned on, and transcripts and full meeting history need a Business or Enterprise plan.